A data analyst has inherited a reporting tool she barely understands and needs to extend it. She wants to learn quickly what she is missing and isn't sure what to tell Claude Code first.

The author of "A field guide to Claude Fable 5" says that Claude can help a person discover unknowns faster. Writing about work with Claude Fable 5, the author gives three reasons: Claude searches a codebase and the internet extremely quickly, it knows much more about the average topic than the user does, and it iterates from failure faster.

The most important part of the process, in the author's view, is giving Claude context about the starting point. The analyst would say where she is in her thought process, disclose her experience with the problem and the codebase, and let Claude work with her like a thought partner.